**Q: How does Anthropic's earnings-analysis skill keep Claude from analyzing the wrong quarter's earnings call?**

It makes Claude check the date printed on the transcript itself before using any transcript. In the workflow of the earnings-reviewer plugin's earnings-analysis skill, the transcript date must match the earnings release date, and the verification checklist allows ±1 day. The workflow's example is a transcript that says "Q2 2023" when the release was "Q3 2024": in that case the wrong transcript has been obtained. Grabbing an old transcript without checking the date is singled out as a common mistake, and a transcript date that doesn't match the release date is also listed as a red flag that means stop.